`server.addr=0.0.0.0:8400 (file)` is the kind of line that a self-hosted Claude Managed Agents server writes to its log at startup. The line gives a setting's key, the value in effect, and where that value came from, which here is the YAML settings file. The server logs such an entry for each setting that you set and for most defaults, so a few defaults may be absent. Secret values are masked: the server prints `***` where the secret would go.